Display text sanitization is a rule that Claude Code applies to skills synced from a claude.ai account, and it requires Claude Code v2.1.228 or later. It covers the display text that the skill supplies, such as its description. Claude Code removes control characters from that text. In text that reaches Claude, the description included, it also escapes angle brackets so that the skill can't imitate Claude Code's internal formatting.